**Q: How would I tell whether the Skill 9 problem selection process worked?**

The scientific-problem-selection meta-framework in Anthropic's bio-research plugin gives indicators at three horizons.

Immediately, look for a clearer project vision, an honest risk assessment, contingency plans, compelling communication materials, alignment between project and values, and confidence in the problem choice.

At 6 months, look for faster major decisions, adversity handled productively, no existential crises, regular Level 2 evaluation (strategic evaluation rather than execution alone), and a project that is on track or pivoting smartly.

At 2 years, look for published results or strong progress, dead-end projects avoided, multiple high-quality options at decision points, skills developed as planned, and a career aligned with your goals. The framework calls time well-spent "the ultimate measure."